Reported accuracies on public benchmarks have shifted by tens of points after re-audits relaxed rigid grading, according to the checklist that Anthropic's eval-audit-and-sweep skill uses to audit evals. The problem arises when exact-match or substring comparison rejects a correct answer over formatting, such as `96.12` vs `96.124991…`, `4` vs `4.0`, casing, whitespace, units, markdown fences, thousands separators or a surrounding sentence. Two remedies are suggested: normalise the prediction and the expected answer before the comparison, or allow a small set of equivalent forms. The check in `audit.md` is called "Not overly rigid."